Whether an edit to a Terraform-managed Claude skill yields a new version or a replacement depends on what was edited. Renaming the skill, which means changing both the `name` in its `SKILL.md` file and the directory that holds it, causes a replacement. Editing a file, such as rewording `sql-style/conventions.md`, publishes a new version. This is how `anthropic_skill`, a resource in the Anthropic Terraform provider, behaves.